**Design note: shipping prompt and tool changes while Claude conversations are running**

*Scope.* An agent on the Claude API using a model with preserved thinking, such as Claude Opus 5.6 or Claude Mythos 5.2. Thinking blocks depend on what preceded them, and a mismatch fails the prefix check and can return a 400 error.

*Problem.* A resumed conversation is an ordinary next request that needs its previous `system`, `tools` and earlier `messages`. A release that edits the system prompt or tools therefore changes conversations in flight. Even the fix that makes the code append-only can count as such a change.

*Decision.* Each conversation record stores what was sent and received. Running conversations keep the `system` and `tools` of their last successful request, since the newest thinking was produced after that version and an earlier one would invalidate it. New conversations get the updated values.

*Safety exception.* A release that removes a tool or changes an instruction for safety must reach running conversations too, by appending. A tool is withdrawn with a system message holding a `tool_removal` block, sent with the beta header for that case. An instruction goes in a `role: "system"` message, on models that accept one.

*Placement during a tool loop.* The assistant turn comes first, then the tool result, then the instruction:

```json
[
  {
    "role": "assistant",
    "content": [
      { "type": "thinking", "thinking": "", "signature": "..." },
      { "type": "tool_use", "id": "toolu_01", "name": "run_tests", "input": { "path": "tests/" } }
    ]
  },
  {
    "role": "user",
    "content": [
      { "type": "tool_result", "tool_use_id": "toolu_01", "content": "2 failed, 48 passed" }
    ]
  },
  { "role": "system", "content": "Plan mode is off. You can edit files." }
]
```